**What's the final thing to stop on the old release? Kubernetes, self-hosted Claude Managed Agents, maintenance window already open.**

The servers go last, after the dispatcher is stopped and the sandbox pods have ended in every environment. Put the server's Deployment name in `$server`, scale it to zero, and wait for the pods to disappear:

```bash
server=$(kubectl -n cma-server get deployment -l anthropic.com/role=server -o jsonpath='{.items[*].metadata.name}')
kubectl -n cma-server scale deployment/$server --replicas=0
kubectl -n cma-server wait --for=delete pod -l anthropic.com/role=server --timeout=90s
```

The wait times out after 90 seconds. Stopping the servers earlier would cost sandboxes any memory store files that they haven't saved. Next comes the database backup.